SEP-985, the Model Context Protocol (MCP) proposal dated 2025-07-16, acknowledged that its fallback to a well-known metadata URL moved work from one side to the other. Server developers gained: they could avoid complex WWW-Authenticate header injection and integrate more simply in distributed environments. Client developers lost some simplicity, since they had to implement metadata discovery logic for cases where the header is absent. As a Final proposal, SEP-985 is a historical record, and the current MCP specification defines what implementers must do.